**Got a plugin with `assessment: null` but a non-null `reason`. Isn't `reason` just the finding?**

It has a second job. In the Claude Enterprise Plugins API, `content_scan.reason` explains why there is no assessment when `content_scan.status` is `errored`, which is the case you're seeing. When `assessment` is `warn` or `fail`, it instead names the scan's main concern, or is `null` if the scan reported none. In every other case it is `null`.

Branch on `status` and `assessment` before you interpret the value. For `warn` and `fail`, values use underscores, as in `guardrail_tampering`, but a request that sends the `ce-plugins-2026-09-01` beta gets hyphens instead. The value `other` covers any other concern, including one newer than the documented list.